**Briefing for teams that receive questions from `/customer-research`**

Support staff who use Anthropic's customer-support plugin can run `/customer-research`, a skill that has Claude research customer questions across multiple sources. The skill instructs Claude to escalate or verify certain questions instead of answering them directly, which brings other teams into the process.

Four subject areas are on its escalate-or-verify list. The first is product roadmap commitments and timelines. The second is pricing, legal terms and contract-specific questions. Security, compliance and data handling make up the third, and the fourth is a specific customer's custom configuration.

The skill's escalation path names six recipients. A subject matter expert takes technical or domain-specific questions. The product team handles roadmap, feature and capability questions. Legal/compliance covers terms, privacy, security and regulatory questions, while billing/finance covers pricing, invoices and payments. Engineering receives custom configurations, bugs and technical root causes. Leadership is the destination for strategic decisions, exceptions and high-stakes situations.

Recipients may be asked to settle a disagreement between sources. In that case the skill prescribes five steps for Claude:

1. State the contradiction explicitly.
2. Identify which of the sources is more authoritative or more recent.
3. Lay out both perspectives with their context.
4. Recommend how the discrepancy can be resolved.
5. Use the most conservative or cautious answer until resolution, if the answer is going to a customer.

For instance, if meeting notes and an email thread describe a customer's custom configuration differently, the question would go to engineering with both accounts described, and the customer would receive the more cautious answer in the meantime.